A hardware tester reflashes lab boards daily and has turned off key checks for them in `~/.ssh/config`. In Claude Desktop, which uses its built-in SSH client on his machine, the boards never ask for a password, so he can't sign in.

```
Host labboard
    StrictHostKeyChecking no
    UserKnownHostsFile /dev/null
```

With the built-in client, a host connects with its key unchecked when three conditions hold: the entry sets `StrictHostKeyChecking no`, it sets `UserKnownHostsFile` to `none` or `/dev/null`, and it sets no `RevokedHostKeys`. His entry meets all three. For such a host, Claude Desktop shows no password or one-time code prompt. He needs to sign in with a key or the SSH agent. A key file with a passphrase must be loaded into the agent, because the built-in client skips it.